**`"user_reject"` and `"user_abort"`**

Both are `source` values on Claude Code's OpenTelemetry event `claude_code.tool_decision`, and both are treated as rejects. `"user_reject"` is emitted when the user chooses "No", or presses `Esc` at a Bash, PowerShell or file permission prompt in the interactive CLI. `"user_abort"` is emitted when a prompt is dismissed without an answer, such as `Esc` at an MCP tool or WebFetch prompt. In Agent SDK and non-interactive `-p` sessions, `"user_abort"` also covers interrupting the turn while a `canUseTool` or `--permission-prompt-tool` request is pending.